**Version origin and serving on an unpinned plugin**

The origin of a new version determines when an unpinned (`served_version_pinned` is `false`), organization-owned Claude Enterprise plugin serves it, provided content scanning is on:

* Plugins API upload: normally served at once.
* Saved in claude.ai or stored by a Git synchronization: it might wait for its content scan, stored while the served version stays the same; otherwise it is served at once.
* Published into the plugin by a member or an administrator: served and pinned when the publish goes through.

A version served at once can leave members without the plugin during its scan and after a failed scan.